**How to add an authorization server route to an MCP tunnel on Docker Compose**

This procedure lets Claude Enterprise reach a private OAuth authorization server through an MCP tunnel, so that members can sign in to a tunneled MCP server.

Before starting, confirm three things. The tunnel is running with a configuration that you can edit and a route to the MCP server. An Owner or Primary Owner is available to add the MCP server's connector. You have the authorization server's metadata, usually found at `/.well-known/oauth-authorization-server` or `/.well-known/openid-configuration`.

Carry out these steps on each host that runs the tunnel stack.

1. Pick the target address. A route exposes every path on its internal host and port to Claude and to any process that can reach the proxy, so prefer an address that serves only the OAuth endpoints.
2. Add the route under `routes` in `config/mcp-proxy.yaml`. Here `docs` is the MCP server and `auth` is the authorization server:

```yaml
routes:
  docs: http://docs-mcp.example.corp:8080
  auth: https://sso.example.corp:8443
```

3. Add the route's name under `servers` in `config/tunnel-client.yaml`, as the entry `- name: auth`.
4. Adjust the proxy's `upstream` settings if the route needs a certificate authority or an address range that the proxy doesn't yet accept.
5. Check the proxy's server certificate. A wildcard certificate, such as the one from the setup component, covers the new hostname. Any other kind has to be renewed with one that covers it too.
6. Apply the change to the running tunnel stack.

The new hostname is the route name plus the tunnel domain shown on the tunnel's page in claude.ai, for example `https://auth.abc123.tunnel.anthropic.com`. It has no port even though the internal address uses 8443, and the route needs no connector. Finish with only your chosen method for giving Claude the endpoint URLs: Tunnel OAuth configuration or split metadata.